**Design note: three errors that trace back to who owns the API key**

Code running in a `limited` cloud sandbox under Claude Managed Agents (beta, header `managed-agents-2026-04-01`) may call the Claude API with a key that another organization owns. That one condition shows up differently depending on the resource, so error handling in sandbox code has to recognize three signals.

For vaults and vault credentials, the API answers 403 and states the problem. The message starts with `The organization that sent this request is not allowed from this sandbox.`

Memory stores, memories and memory versions also get a 403, with different wording. Their message begins `This credential's organization is not allowed from this sandbox or network.` This should be kept apart from a second memory message, `Requests sent from a sandbox with restricted network access are not allowed to create, change or delete memory stores or memories.`, which is the 403 for other memory store, memory or memory version requests that make a change.

File transfers are the hard case. An upload or download can come back as a 404 whose message gives no cause, so it reads like an ordinary missing file. A handler that reports every 404 as "file not found" would hide the real problem. The diagnostic step is to find out which organization owns the key in use, and if it is another organization, the file call has to be made outside the sandbox.

The design consequence is the same for the vault and memory 403 errors: those calls belong in code that runs outside the `limited` sandbox.